A podcast network's backend engineer has a fixed set of genres and a tool that returns labels with scores. He is wondering where the allowed genre names belong. In the text classification example of the Claude Cookbook's JSON extraction recipe (April 3, 2024), which uses Claude's tool use from Python with `claude-haiku-5-5`, the predefined categories go in the prompt. The `print_classification` tool's schema lists none of them. It only says that each item in `categories` has a string `name` and a numeric `score`.

```python
query = f"""
<document>
{text}
</document>
Use the print_classification tool. The categories can be Politics, Sports, Technology, Entertainment, Business.
"""
```

The variable `text` holds the passage to classify, and `query` becomes the user message in `client.messages.create`. To use his own genres, the engineer edits that last sentence of the prompt and leaves the tool definition as it is.